The night before setting up a contracts assistant, a commercial counsel wants to gather whatever paperwork she will be asked for, and she isn't sure how much is enough.

The cold-start-interview skill of the commercial-legal plugin, part of Anthropic's anthropics/claude-for-legal repository, tells Claude to request seed documents during the interview. These are 5-10 recent signed agreements, plus an escalation matrix if one exists. More agreements are better, and the skill notes that 20 gives a clearer pattern. Claude is told to read the seed documents to extract the positions the team actually takes.

She can supply them in three forms: file paths, Google Drive links, or record IDs from a CLM, the team's contract lifecycle management system. The escalation matrix is requested only if it exists, so a team without one supplies just the agreements.